The bookkeeper for a furniture wholesaler has three chores waiting on Monday. A customer has sent a purchase order that needs billing, a new timber vendor has sent its first invoice and is not yet set up, and the owner wants to know how much cash the business holds in each currency. The firm banks through Airwallex, and he asks whether Claude could help with any of it.

All three chores match the examples in the listing for Airwallex AgentOS, a plugin in the Claude plugin marketplace. The listing names three tasks that a user can request in plain language: setting up invoices from a PO (purchase order), onboarding suppliers from invoices, and checking the current cash position across currencies.

The listing introduces these with "e.g.", so they are examples of the actions that the plugin says it can orchestrate across an Airwallex account.